`renderTablePage(data, page, pageSize = 50)` is the table pagination function shown by the build-dashboard skill in the data plugin of Anthropic's knowledge-work-plugins repository. It calculates `start` as `page * pageSize`, takes `end` as the smaller of `start + pageSize` and `data.length`, and slices out that range as `pageData`. Only `pageData` is rendered, and pagination controls display text such as "Showing 1-50 of 2,340".

```javascript
// Efficient table pagination
function renderTablePage(data, page, pageSize = 50) {
    const start = page * pageSize;
    const end = Math.min(start + pageSize, data.length);
    const pageData = data.slice(start, end);
    // Render only pageData
    // Show pagination controls: "Showing 1-50 of 2,340"
}
```